**I thought India was the only place in South Asia with Claude. My study partner is in Dhaka, so is she out of luck?**

She can use it. Bangladesh is a location where Claude can be accessed, and India is only one of seven supported South Asian countries. The full group is Bangladesh, Bhutan, India, the Maldives, Nepal, Pakistan and Sri Lanka. You and your study partner in Dhaka could add classmates from Kathmandu, Karachi or Colombo, and all of them would be in supported locations. The Claude Help Center article "Where can I access Claude?" names all seven countries.